**Our admin enabled EFS, so I assume every call from our organization is covered now and my service config can stay untouched. Correct?**

No. Enterprise Frontier Safeguards (EFS, in beta) on Claude Models on Google Cloud (Anthropic managed) is turned on per workspace. It applies to every request to every model in a workspace that has it on, and the Default Workspace can't use it.

Your requests therefore need the ID of the new workspace created for EFS. Use that ID in the test requests that check the setup, and keep using it in every later request that EFS should cover. Don't repoint your live service yet, though. Real traffic stays on your existing workspaces until the setup check is complete, and the early test requests must carry no sensitive data.